`not available for HIPAA-configured organizations` is part of a 400 error message from the Claude Messages API. The API returns it when a request uses async tools and the request's organization has HIPAA readiness enabled, since the feature isn't offered to such an organization. A request counts as using async tools if it has the wait tool, a running result, or a late result. To fix it, turn the async calls into ordinary calls, each with one final result, and remove the wait tool from `tools`.